**Q: My Managed Agents session came back with `"vault_ids": []`. Did something break?**

An empty array is the normal value when no vaults were supplied. On a Claude Managed Agents session object, such as the one that the beta endpoint `POST /v1/sessions` returns, `vault_ids` is an array of strings listing the IDs of the vaults attached to the session at creation. A session created with one vault shows its ID:

```json
"vault_ids": [
  "vlt_011CZkZDLs7fYzm1hXNPeRjv"
]
```

A session created without any vaults returns the field with nothing in it. If you expected an ID there and the array is empty, the session was created with no vaults supplied, so review the request that created it.